**How a Rust client learns that a session gave up**

A Claude Managed Agents session (beta) that abandons its work says so with a status event, either `SessionStatusIdle` or `SessionStatusTerminated`. An error report alone does not carry that meaning. A loop that breaks on the first `SessionError` quits too soon and misses whatever follows, so it should print the error and call `try_next()` again.

```rust
// Event = BetaManagedAgentsStreamSessionEvents
match event {
    Event::SessionError(event) => eprintln!("{:?}", event.error), // keep reading
    Event::SessionStatusIdle(idle) if idle.stop_reason.kind() != "requires_action" => break,
    Event::SessionStatusTerminated(_) => break,
    _ => {}
}
```